The settings file of a self-hosted Claude Managed Agents server holds three keys for risk detection, the feature that flags risky agent sessions. Each key has a matching environment variable:

| Key | Environment variable |
| --- | --- |
| `risk_detection.serve` | `CMA_RISK_DETECTION__SERVE` |
| `risk_detection.retention_age` | `CMA_RISK_DETECTION__RETENTION_AGE` |
| `console.timezone` | `CMA_CONSOLE__TIMEZONE` |

A dot in a key marks one level of nesting, and a key joins any section of that name that already exists. Docker Compose and Kubernetes installations use the file, not the variables. On Kubernetes, the keys sit under `config` inside the existing `server` block. Every edit must then be applied.